**Requests about setting up or tuning Claude Code**

Someone bringing Claude Code to a project for the first time may ask how to set it up. Other users want to tune an existing setup, improve their workflows, find out which features are worth using, or simply get automation recommendations. Example phrasings in the claude-code-setup plugin's README include "help me set up Claude Code" and "what hooks should I use?". Requests of these kinds are what the plugin's skill, `claude-automation-recommender`, in anthropics/claude-plugins-official, is meant to handle.